A fresh Stripe dispute is placed directly on the owner's watch list, provided Stripe is connected; Stripe settlements, sales trend and failed payments are read too. PayPal or Square provide the 7-day settlements, sales trend and failed or pending transactions. Commerce businesses with Shopify connected also see orders, revenue, sales trend and fulfillment issues, and a connected Square account reports fulfillment issues. The skill behind these payment and commerce reads is business-pulse, in Anthropic's small-business plugin.